**Q: If a subagent's model gets switched partway through a turn, is there any record of which model it ended up on? I'm using the Claude Agent SDK for TypeScript.**

Yes, in the output of the Agent tool. Version 0.3.212 of the TypeScript SDK changed that output to include the resolved model when a mid-turn model swap changed the subagent's model. Note the condition attached to the change: it covered the case where a swap during the turn altered the subagent's model. For logging which model a subagent resolved to after such a swap, read the Agent tool output on version 0.3.212 or later.